# Code review: an update meant to switch off dynamic workflows

**Context.** A team runs an agent on Claude Managed Agents (beta, on the Claude API) whose `multiagent` type is `multiagent_20261001`, a type not available on Amazon Bedrock. Dynamic workflows let that agent write a program that runs many agents in the background. The pull request tries to stop them with this update body:

```json
{ "multiagent": { "type": "multiagent_20261001", "workflows": null } }
```

**Blocking: `null` has the opposite effect.** A setting sent as `null` takes its default, along with everything inside it, no matter what was stored. The default for `workflows` is enabled, so this body turns the feature on. Send this instead:

```json
{
  "multiagent": {
    "type": "multiagent_20261001",
    "workflows": { "type": "disabled" }
  }
}
```

The setting then remains off until a later update enables it. `subagents` follows the same rule.

**Fine as written: leaving out `subagents` and `advisor`.** While the type stays the same, an update alters only what it sends, and omitted settings or fields hold their stored values. If someone later adds a `predefined_agents` list, note that it replaces the stored list and isn't appended to it.

**Blocking: the custom tool `ant__lookup`.** This agent already has a tool by that name, and the `ant__` prefix is reserved. The update returns a 400 error until `tools` is sent without the name, so include the rename or removal here. The same advice holds for an update that turns dynamic workflows on. New sessions are also refused with a 400 when their agent, or an agent in either `predefined_agents` list, has such a tool.

**Question: the description says open sessions will lose workflows.** They won't. A session takes a copy of the setting at creation, and later edits to the agent leave existing sessions unchanged.